After pushing rebuilt containers to the company registry, a developer at an airline catering business renders the chart for his menu-planning integration and still sees the published images listed.

A Helm install of an MCP tunnel in Claude Enterprise has to be pointed at images built with a forward proxy's certificate authority (CA) certificate. In `values.yaml`, he sets `repository` and `digest` under `gateway.image` for `tunnel-gateway` and under `tunnel.client.image` for `tunnel-client`:

```yaml
gateway:
  image:
    repository: registry.example.corp/tunnel-gateway
    digest: <digest of your build>
tunnel:
  client:
    image:
      repository: registry.example.corp/tunnel-client
      digest: <digest of your build>
```

These values merge into the existing `gateway` and `tunnel` keys, and only images that he rebuilt need them. He also lists a pull Secret under `imagePullSecrets` and creates that Secret before deploying. When he renders the chart again, he checks that the images show his digests.